**Which status to expect when retention falls short**

Insufficient data retention stops a Claude API call to any Covered Model (a model that requires 30-day retention unless the organization qualifies to use it with zero data retention), and the model called determines the response.

| Model | Status | Error type |
|---|---|---|
| Claude Opus 5.6 | 400 | `invalid_request_error` |
| Claude Fable 5, 5.1, 5.2 | 400 | `invalid_request_error` |
| Claude Mythos 5, 5.1, 5.2 | 404 | `not_found_error` |

A handler that looks only for 400 misses the Claude Mythos case. That 404 isn't conclusive, because missing model access produces it too.